An IT administrator at a university has a token in hand, yet Zoom keeps rejecting his requests with "Invalid access token" and, on another call, "does not contain scopes". He cannot tell where to look.

According to the rest-api skill of the partner-built Zoom plugin in Anthropic's knowledge-work-plugins repository, these two Zoom REST API errors have four common causes:

- The OAuth app type is wrong for the use case.
- The token comes from the wrong account or app.
- Scopes were not granted or not activated.
- `me` is used incorrectly, given the User OAuth vs Server-to-Server (S2S) OAuth rules.

He can go through them in turn: confirm which app type he has, confirm which account and app issued the token, list the token's current scopes against the endpoint, and review each request that uses `me`.